**Troubleshooting: a slow, token-heavy response after changing accounts**

*Symptom.* A conversation started under one account is continued under another. No error appears, but the next response takes longer and uses more tokens than expected.

*Models.* Claude Mythos 5.2, Claude Fable 5.2, Claude Sonnet 5.5, and Claude Haiku 5.5.

*Cause.* Thinking blocks are the encrypted reasoning that the Messages API returns and that clients send back on later turns. On these four models, only the creating account or an account linked to it can read a block. When a request carries thinking from an unlinked account, the API drops that thinking and lets the request continue. The next response may be slower and consume more tokens, much as it would after a compaction.

*What to check.*

1. Identify the account that produced the earlier turns and the account that is sending the current request.
2. See whether the two share a parent. Accounts are linked automatically when they belong to the same Claude Platform parent organization, the same AWS organization, or the same Google Cloud organization.
3. In Claude Code, consider whether you switched accounts partway through the session. That switch has the same effect: the response that follows is slower and uses more tokens.

*A different problem.* Thinking from an unlinked account does not cause an error. If the API did return one, look at preserved thinking, the check that rejects a request when the system prompt, tools, or messages ahead of an earlier thinking block were modified.